A designer adapting a plant report wants little "Matched" and "Blocking" labels and reaches for the page's blue. The Claude for Manufacturing artifact style guide rules that out. Its status pill, a small rectangular stamp, uses semantic colors only (good, warn, critical) and never the accent.

The pill has a 2px radius and uppercase text at weight 600 and size `--text-xs`, letter-spaced 0.04em. Each class pairs the soft token as background with the strong token as text color.

```css
.status {
  display: inline-block;
  padding: 0.15rem 0.55rem;
  border-radius: 2px;
  font: 600 var(--text-xs) var(--font-body);
  text-transform: uppercase;
  letter-spacing: 0.04em;
}
.status--good { background: var(--good-soft); color: var(--good); }
.status--warn { background: var(--warn-soft); color: var(--warn); }
.status--critical { background: var(--critical-soft); color: var(--critical); }
```

In the guide's examples, "Matched" takes `status--good`, "Review" takes `status--warn` and "Blocking" takes `status--critical`.